An admin who wants Google's Model Context Protocol (MCP) tools out of Claude's reach in Claude Tag's federated agent access has to combine several controls, on every Google Cloud connection that applies in the Slack channel. In the **Edit connection** dialog, **Allowed hosts** should name individual service hosts, with no `*.googleapis.com` or `www.googleapis.com`, and **Path prefixes** should cover just the REST paths in use. In IAM, neither the federated identity nor its service account should hold the permission to call MCP tools. Roles such as **Owner**, **Editor**, and **MCP Tool User** (`roles/mcp.toolUser`) carry that permission, which is named `mcp.tools.call`.